Three colleagues at a design agency hit the same Claude Code error, `Can only use --worktree in a git repository`, after passing `--worktree` to get an isolated copy of their files (a git worktree). Each needs a different fix.

Mei's prototype folder has no version control. She runs `git init` in it, makes a first commit, and tries `claude --worktree` again.

Omar's folder is an SVN checkout. For a checkout under another version control system, he sets up the hook that the error message suggests. A `WorktreeCreate` hook takes over from the default git behavior and creates the working copy.

Lena realizes that she only wants Claude to edit the folder as it stands. She drops the flag and starts `claude` without `--worktree`, which works directly in that directory.